**Q: Writing a Claude Code mod. The tool I register sits behind tool search. Can I get its schema into the prompt up front?**

Set `isDeferred` to `false` when you register the tool with `$.tool.register`, the call a mod uses to add a tool. Claude Code 2.1.293, released October 7, 2026, added the `isDeferred` option for mods. With `isDeferred: false`, the tool's schema is listed in the prompt from the start, so the model sees it right away instead of having to find it through tool search. The option arrived in 2.1.293, so you and anyone running your mod need that version or later. The command `claude --version` prints the installed version.